**My MCP client dropped offline overnight. Will the notifications it missed be waiting when it reconnects?**

With the existing Model Context Protocol notifications, such as `notifications/resources/updated`, they won't. Those arrive only on an open `subscriptions/listen` stream, so a client that isn't connected gets nothing. They also have no cursor, meaning no saved position to resume from. Whatever happened during the gap is lost, and the client has no way of knowing that it missed something.

The MCP Events extension (Beta) addresses both problems. Its poll and webhook delivery modes work without a live connection, and a client can resubscribe with a stored cursor. Replay is optional per event type, though: when an event type has no addressable history, the server returns `cursor: null` and events during a gap can't be recovered.